Planning the next sprint for a catering-order intake system, a team lead drafts a ticket titled "rewrite all schema models", assuming that a major release of the Claude client demands the newer generation of their validation library.

That ticket can be closed. The `anthropic` Python SDK 1.x continues to support both Pydantic v1 and Pydantic v2, so going from 0.x to 1.x forces no Pydantic migration.

The environment work is limited to four items. Python must be 3.10 or newer. The `anthropic` requirement is rewritten, for example to `anthropic>=1,<2`, and the lockfile regenerated. An `httpx-aiohttp` pin is removed if it existed only for `DefaultAioHttpClient()`. Finally, `httpx2>=2.0` is declared if project code imports `httpx2` directly, and `httpx` is kept only if something besides the SDK uses it. Nothing else about the environment changes.